**Keeping outside factors from deciding a latency test**

Traffic load, time of day, task mix, cache state and the choice of client should not be what separates two timings of a Claude API application. To leave the change under test as the difference, the old and new versions run in a single session on identical tasks, taking turns. The prompt cache is kept warm, and the test client is one that sees what production sees. This arrangement is an interleaved, same-run comparison, and it is the method for a fair before-and-after figure.